Claude 2.1 showed two accuracy gains that Anthropic reported on December 6, 2023. It had a 30% reduction in incorrect answers compared with Claude 2.0, and its rate of mistakenly stating that a document supports a claim when it does not was 3-4x lower. Anthropic attributed both improvements to the model being trained on real-world, complex retrieval tasks.